**Minimum setup before I can call Claude Managed Agents from a Maven project?**

Two pieces: the Anthropic Java SDK dependency and a client. The artifact is `com.anthropic:anthropic-java`, shown here at version 3.24.0:

```xml
<dependency>
    <groupId>com.anthropic</groupId>
    <artifactId>anthropic-java</artifactId>
    <version>3.24.0</version>
</dependency>
```

The client comes from `AnthropicOkHttpClient`, located in the `com.anthropic.client.okhttp` package:

```java
import com.anthropic.client.okhttp.AnthropicOkHttpClient;

var client = AnthropicOkHttpClient.fromEnv();
```

`fromEnv()` picks up credentials from `ANTHROPIC_API_KEY`, `ANTHROPIC_AUTH_TOKEN` or an `ant auth login` profile, so no key appears in your code. Managed Agents calls then go through the beta namespace, for example `client.beta().agents()`, `client.beta().environments()` and `client.beta().sessions()`.